**Citations on AWS**

Three AWS offerings support citations, the feature with which Claude returns the text from a supplied document that backs each claim. They are Amazon Bedrock, Amazon Bedrock (bedrock-runtime) and Claude Platform on AWS. All three have the same entry: the Messages API is Available, and the model coverage is all models. The feature's status on each of these platforms is stable.